**Q: I set `--release-idle-session-min 30` on our Claude Code self-hosted runners, but one session has held its slot for hours. Shouldn't that flag catch everything?**

It only catches sessions that count as idle, and some don't. Examples include a session whose turn has ended and isn't waiting on its user but still has a background task running, one whose turn waits on an approval that a non-MCP tool requests while that tool runs, and one whose turn waits on an MCP server's `elicitation/create` request. While a session is in such a state, it keeps its slot past the idle limit.

Also set `--kill-session-after-min`, the backstop for runaway sessions. Both flags belong to self-hosted environments, which are in public beta on Team and Enterprise plans.